A publication-ready final report is one of six marks of a successful equity research initiation workflow. The others are numbers that cross-check between outputs, every required deliverable produced, every quality standard met, every input verification passed, and all 5 tasks completed in order. The target is institutional output at the level of JPMorgan, Goldman or Morgan Stanley, for covering a company comprehensively for the first time. These criteria are set by initiating-coverage, a skill in Anthropic's financial-services GitHub repository.